**Hackathon weekend, and a model that can't simply be picked up**

Three engineers at a smart-lock maker plan a weekend prototype that reviews their mobile app for weaknesses. One of them has heard good things about Claude Mythos 5 and proposes dropping `claude-mythos-5` into the config on Saturday morning.

That plan skips a step. Anthropic makes Claude Mythos 5 available only to organizations it has verified through one of its verification programs, and the Cyber Verification Program is one example. Verification applies to the organization, so the company has to be verified before its engineers can use the model.

The way in is an application: the company works out which program covers its use case and applies to that one. Until it is verified, the prototype needs a different Claude model.